**Skill usage for members of one RBAC group**

A user who held a group for only part of a UTC day still counts toward that group for the day when Claude Enterprise skill usage is filtered by group. This time-of-usage attribution is evaluated for every day the request covers. The group can be identified by its bare UUID or by the tagged `rbac_group_...` id that responses and the spend-limits API emit. On the Claude API's `GET /v1/organizations/analytics/skills` (scope `read:analytics`), the dimension is `rbac_group_id` in `filter[]`:

```http
GET /v1/organizations/analytics/skills?starting_date=2026-03-01&filter[]=rbac_group_id:{id}
```